# Help desk questions: Claude Desktop SSH sessions and the required sandbox

**A user sees "A required sandbox isn't available". What happened?**
The organization set `sshHostSandboxUnavailable` to `refuse` in Claude Desktop's configuration. Claude Code on the SSH host checked for the sandbox when it started, found it unavailable, and exited. Had the key been unset or `warn`, the session would have run with a warning, and shell commands could have run outside the sandbox.

**A session on the same host was working this morning. Why did it stop after being resumed?**
Claude Code runs the check at each start. A session already in progress continues until it next starts, and resuming is a start.

**Do scheduled runs and side chats get checked too?**
Yes. Each of them counts as a start, so either one can be refused while an older session on that host is still running.

**The session opened with no card, but shell commands keep failing. Is that `refuse`?**
This matches a sandbox that passed the check at start and failed later. The session begins normally, and each shell command that would run in the sandbox fails or is refused. Send the case to whoever administers the host, because the fix is to repair the sandbox there.

**How can administrators tell which sessions run under `refuse` without a confirmed sandbox?**
Claude Desktop's sandbox event reaches the organization's collector. Searching that event for `refuse_set` finds sessions that started under `refuse` and have no confirmed sandbox.